After a confusing release week, Yusuf wants to reconstruct when Claude Code was let through the team's release check and when it was stopped. So far he has pieced this together from chat messages and colleagues' memories.

The check is a hook, a script that runs before Claude acts and can allow, ask, or block. Claude Code can log a hook's allow and block decisions with a timestamp, on the condition that OpenTelemetry events are exported. Setting up that export is Yusuf's first step.

He should also know about a gap. Older Claude Code builds leave no record when a managed hook, meaning one in the managed settings owned by the platform or IT admin, refuses a direct tool call. On those builds, a missing log entry does not show that no refusal took place.